Before a rollout to a media company's editors, Andre wants the model provider behind his Portkey gateway to review risky actions that Claude attempts, such as shell commands. He looks for the switch that hands the provider enough context to do so.

In Claude Desktop on third-party (3P) with an LLM gateway, that switch is `inferenceGatewayAutoModeServerChecks`, shown as **Server-side Auto mode checks**. It is a boolean, available since version 4.16336.0, and it sends session details so that your provider checks risky actions. Andre turns it on and makes sure the gateway forwards the `anthropic-beta` value and `safeguards`, and returns `safeguard_results` and tool-use IDs, unchanged.

He should also know that the key is deprecated for Auto mode in favor of **Allow Auto mode**. Turning it off will cover only shell commands outside Auto mode.